Claude may send a Teams message with nobody asked beforehand when two conditions meet. First, an admin has set the relevant Teams write tool in the Microsoft 365 connector to Always allow. Second, Claude is working in "Automatically approve" mode or in certain scheduled tasks. A Claude Code routine is one such task, and a cloud scheduled task set to "Automatically approve" is another.